**Q: Say the solver patches a hole and the very same hole turns up again. What does the math-olympiad skill do then, and is it ever allowed to just give up?**

The math-olympiad skill in Anthropic's anthropics/claude-plugins-official repository addresses both situations. When the same gap appears twice, its advice is to step back, because the case split may be obscuring a unified argument. In the skill's words, "Three lines sometimes does what twelve pages couldn't."

Abstaining is allowed and encouraged. The skill advises saying "no confident solution", on the grounds that being wrong and confident is worse than an honest abstention. These are the fourth and fifth of its "five things that change outcomes".